**Can I set `MCP_INSPECTOR_SECRET_KEY` as a backup in case my key file isn't mounted? I was going to use something easy to remember.**

Neither part of that plan fits. In the MCP Inspector, `MCP_INSPECTOR_SECRET_KEY` holds the passphrase for the file secret store directly, while `MCP_INSPECTOR_SECRET_KEY_FILE` holds the path of a file containing it. They are alternatives: setting `MCP_INSPECTOR_SECRET_KEY_FILE` together with a non-blank `MCP_INSPECTOR_SECRET_KEY` is an error. Pick one, and note that the file variant is the preferred option.

If you go with `MCP_INSPECTOR_SECRET_KEY`, use a generated, high-entropy value in place of a memorable phrase. The web client, CLI, TUI and `mcpdo` all read both variables.